**Setting up a CI job that registers our customer-managed key with Claude Platform via the Python SDK. Which secrets should the job's environment contain, and does the client need special arguments?**

The job needs one credential: an access token with the `org:admin` scope, stored in `ANTHROPIC_AUTH_TOKEN`. The Admin API calls for a customer-managed encryption key (CMEK) authenticate with that token, and a client built with no arguments reads it from the environment:

```python
import anthropic

client = anthropic.Anthropic()
```

Make sure `ANTHROPIC_API_KEY` is unset in that job. If your pipeline injects it for other steps and both variables end up present, the SDK sends the API key and not your access token. The `ant` CLI makes the same choice, so the rule holds if you use the CLI there too.